**`{"role": "system"}` messages inside `messages`**

A message with `"role": "system"` placed in the Claude API `messages` array delivers new system instructions after the cached prefix, leaving the top-level system prompt unedited and the prompt cache valid.

```json
{"role": "system", "content": "From here on, answer in French."}
```

No beta header is involved. The supported models are Claude Opus 4.8, Opus 5, Opus 5.5, Opus 5.6, Fable 5, Fable 5.1, Fable 5.2, Mythos 5, Mythos 5.1, Mythos 5.2, Sonnet 5.5, Sonnet 5.6 and Haiku 5.5.